**Q: Is Claude Sonnet 4.6 still ahead of the Opus models at hitting click targets, or did Claude Opus 4.7 change that?**

The comparison applies to models that use the `computer_20251124` computer use tool, which is in beta and needs the `computer-use-2025-11-24` header.

Against Claude Opus 4.6, Claude Sonnet 4.6 has the edge: its clicking is more mechanically precise, and it is more robust when screenshots need heavy downscaling.

Claude Opus 4.7 narrows that gap. Its click precision is roughly comparable to that of Claude Sonnet 4.6. It also has a higher resolution limit, so your screenshots need less downscaling before you send them.